**How to govern who has access to Claude with a Compliance API integration**

This procedure applies to Claude Enterprise organizations that want Claude users and accounts managed in an identity or inventory tool. Claude Platform customers contact their Anthropic sales team instead.

1. **Enable the API.** Only the Primary Owner can turn on the Claude Compliance API, from Organization settings > API. For an organization linked to a parent, the parent's Primary Owner enables it for every linked organization.
2. **Create an access key.** Click "+Create key" under Keys on the same page. The Primary Owner can create a key covering all linked organizations, while an Owner's key is limited to that Owner's organization. Admins do not see this page.
3. **Pick the integration that answers your question.**
   - For access reviews informed by actual usage, dormant-account detection, and automated lifecycle workflows, use C1.ai. Its identity governance covers Claude Enterprise and Claude Platform.
   - To see who uses Claude and whether their access is current, use CloudEagle.ai. It combines activity data with usage and spend analytics, automates provisioning and deprovisioning, and governs Claude next to other SaaS and AI tools.
   - To tie Claude Code activity to real developer identities, use Endor Labs AI Governance. It pulls Claude Enterprise users, roles, and groups so that guardrails for AI coding agents can follow role and group.
   - To build an auditable AI inventory from members, conversations, and activity, use Capsule Security, which adds continuous visibility, data-leakage detection, rogue-agent detection, and audit-ready governance.
4. **Connect the platform** by following that vendor's setup guide.